Chunked pseudo-streaming to Zoom Scribe means uploading browser microphone audio as a series of short files instead of one long recording. The Scribe skill of the partner-built Zoom plugin (anthropics/knowledge-work-plugins) gives two reasons it works. It lowers the chance of a frontend `504` on longer synchronous requests, and it gives incremental transcript updates without waiting for one long request. The skill still reserves the pattern for lightweight browser demos or rough incremental transcripts.